Freight quotes for a beekeeping-supply shop come from four carrier portals, and the owner's nephew has been copying parcel weights into each one by hand. A developer hired to automate the chore notices that every step, from entering the destination to reading the price, happens on a page in a web browser. No desktop program is involved.

Claude Opus 4.8 on Claude Platform has a tool meant for this shape of work. The browser use tool handles tasks inside webpages, and its identifier is:

```text
browser_toolset_20260801
```

The model supports it alongside computer use, which has identifiers of its own: the `computer_toolset_20260801` toolset and the `computer_20251124` tool version. Because the quote-gathering job never leaves the carriers' webpages, the developer picks `browser_toolset_20260801` for the agent.